Editing a file in place, issuing a Bash command, or producing a program in a language other than Python all fell outside a Python-only tool. Anthropic covered these tasks on September 2, 2025, with a beta release that replaced the original Python-only tool on the Claude Platform. That release was v2 of the code execution tool.